**Q: For something like HSR or CFIUS, I figure the closing-checklist skill just fills in the usual waiting period Claude already knows. Is that how it works?**

No, and the skill forbids it: "Do not populate a timing assumption from memory." The closing-checklist skill in Anthropic's corporate-legal plugin (claude-for-legal repository) notes that antitrust, foreign-investment and sector-specific approvals, such as HSR-style filings, CFIUS and industry regulators, have jurisdiction-specific mechanics, thresholds and timing windows that change. Before populating those items, Claude is told to extract the name of each regulatory condition from the purchase agreement and then research the currently operative mechanics: who files, when, what triggers a second request, and what the waiting period is. It is also told to cite primary sources and verify that they are current.